A paralegal supporting a hospitality company's acquisition team must compare the same few terms across a stack of supplier agreements. The supervising attorney wants a spreadsheet in which each entry can be traced back to the document it came from.

That is the job of this command in the M&A module of Anthropic's Corporate Counsel Plugin, from the claude-for-legal repository:

```
/corporate-legal:tabular-review
```

It reviews a document set against a typed column schema, meaning a defined list of data points, each with a type. The table has one row per document and one column per data point, and every cell is cited to source. Output comes as `.xlsx`, `.csv` or markdown. The results also feed the plugin's material-contract-schedule skill, which builds the disclosure schedule of material contracts. The finished table is a draft for attorney review.